# Troubleshooting Claude Code background sessions

These entries cover background sessions, the terminal-free Claude Code conversations listed in agent view (`claude agents`, a research preview).

**A session was reported as backgrounded but exited at once.**
Check the launch output for a `no agent named` warning. A command such as `claude --agent code-reviewer --bg "address review comments on PR 1234"` needs `code-reviewer` to be a subagent you have defined. When nothing matches, the session ends immediately with an `--agent '<name>' not found` error even though the backgrounded message printed. Correct the name and launch again.

**The conversation says a workflow `could not be resumed`.**
A dynamic workflow was running when the session went to the background. Such a run proceeds only once Claude relaunches it in the background session. Ask Claude to relaunch the workflow, and expect that Claude Code might request your approval first.

**Resuming printed a `note:` line and a new ID.**
On Claude Code v2.1.257 or later, `claude --resume <full-session-id> --bg "<prompt>"` has two possible results. The session can continue under its own ID, with a single row in `claude agents`. Otherwise Claude Code starts a copy under a new ID, and the `note:` line explains why continuing in place wasn't possible.

**`/fork` refuses to copy the session.**
The `/fork` command copies the current conversation into a new background session. It declines when the session was started with launch flags that a copy wouldn't inherit, for example a replaced system prompt or a `--tools` allowlist. Claude Code tells you so and makes no partial copy. Sessions dispatched from agent view aren't affected: their copies launch with the same agent definition and appended instructions.